A regional library's catalog assistant depends on a vendor appliance that hands out identity tokens on a slow schedule nobody can change. The assistant has to renew its Claude API access more often than new tokens arrive, and those renewals fail with `jti_reused`.

Workload Identity Federation exchanges an identity provider's JWT for a short-lived Anthropic token, and by default it accepts a JWT with a `jti` claim only once. The normal remedy is to rotate the identity token well within the minted token's lifetime.

When rotation can't happen that often, you can disable `check_jti` on the federation issuer, the `fdis_...` resource that registers the identity provider with your organization. Treat this as a last resort. It removes replay protection for every federation rule on that issuer, so other workloads that federate through it lose the protection too.